**Comparison: how gap-surfacer reminds owners, by gap type**

In the regulatory-legal plugin of Anthropic's claude-for-legal repository, the gap-surfacer skill labels each tracker entry with a `gap_type`, and that label sets the reminder schedule. The due-date logic runs during the status report and the scheduled agent, and it examines only entries whose status is "open" or "in-progress".

| Type | Reminder window | Once the date has passed |
|---|---|---|
| `partial`, `full`, `new-policy`, `none` | Due within 30 days | A compliance gap is flagged overdue and a Slack DM is previewed |
| `comment-decision` | Comment deadline within 21 days | If no comment was filed: flagged overdue, DM previewed, owner asked to update the status |
| `watch` | No automatic reminder | Not a compliance deadline |

The 21-day window is tighter because the period for drafting a comment is shorter. In both windows, a reminder is prepared only when none went out in the previous 7 days, and every message, overdue notices included, waits for the user to confirm the send. An unverified rule is never classed as Overdue.

A lapsed `comment-decision` item has two proper endings, each with a note: `risk-accepted` records a deliberate choice not to comment, and `closed` records that a comment was filed.

A `watch` item is revisited when someone reviews the tracker or when a notice of proposed rulemaking (NPRM) is logged for the same regulation. Both `watch` and `comment-decision` entries are pre-rule tracking items, so the status report lists them under a separate forward-looking "Watch items" heading, apart from the overdue and due-soon compliance deadlines.